**Setting the model, token limit and prompt for a Go tool runner**

Choosing a model, capping output tokens and supplying the opening question all happen in one nested struct when the Claude Go SDK's tool runner, a beta helper for automatic tool execution, is set up. The question is a text block inside a user message. These values fill the `BetaMessageNewParams` field of an `anthropic.BetaToolRunnerParams`, which is handed to `client.Beta.Messages.NewToolRunner` together with the tools as a `[]anthropic.BetaTool`.

```go
params := anthropic.BetaToolRunnerParams{
	BetaMessageNewParams: anthropic.BetaMessageNewParams{
		Model:     anthropic.ModelClaudeOpus5_6,
		MaxTokens: 1024,
		Messages: []anthropic.BetaMessageParam{
			anthropic.NewBetaUserMessage(anthropic.NewBetaTextBlock("What's the weather like in Paris?")),
		},
	},
}
runner := client.Beta.Messages.NewToolRunner([]anthropic.BetaTool{getWeather}, params)
```